**Scope of the continuation's `tools`**

`tools` on a continuation request does more than repeat earlier configuration. In programmatic tool calling, a Claude API feature built on code execution version `code_execution_20260120` or later, the continuation is the request that returns a tool result to paused code. The definitions listed there are the ones that Claude can use for the rest of the turn, and they are also the ones available to the running code. Sending the same array as the original request keeps both supplied.